An operations lead at a design agency is scoping what an assistant connected to her Zoom account could help with, and asks for the full inventory of actions before promising anything to her team.

The Zoom plugin in the anthropics/knowledge-work-plugins repository bundles a main Zoom MCP server, and its tool reference lists four tools on it:

- `search_meetings`, a read-only search for semantic meeting discovery
- `get_meeting_assets`, which retrieves a meeting's summary, recording, whiteboards, Zoom Docs and related artifacts
- `recordings_list`, which lists a user's cloud recordings
- `get_recording_resource`, which fetches transcript-like, summary-like and playback resources for one meeting

Creating or reading Zoom Docs belongs to a separate server, `zoom-docs-mcp`. The reference treats the live MCP `tools/list` response as authoritative for the current list, so she can confirm these four there.